# Worked example: summarizing a Claude conversation on Amazon Bedrock with a beta

A developer is designing a recipe app with Claude Opus 4.6 on Amazon Bedrock's `bedrock-runtime` endpoint and wants the conversation summarized. Compaction on demand does this. It is a beta feature, enabled by the name `compact-2026-09-04`.

**Where the beta name travels.** On this endpoint, both the Anthropic SDK and the `ant` CLI call Bedrock's InvokeModel API. InvokeModel looks for betas in an array called `anthropic_beta` inside the request body. It does not read them from a header.

**Setup.** Claude Opus 4.6 falls among the models numbered 4.6 or lower, which don't support API version `2026-10-21` on Bedrock. Install the last major Python SDK version before it:

```bash
pip install -U "anthropic[bedrock]<2"
```

**The request.**

```python
from anthropic import AnthropicBedrock

client = AnthropicBedrock(aws_region="us-west-2")

response = client.beta.messages.create(
    model="global.anthropic.claude-opus-4-6-v1",
    max_tokens=16000,
    betas=["compact-2026-09-04"],
    messages=[
        {"role": "user", "content": "Name the main entities for a recipe app."},
        {"role": "assistant", "content": "Recipe, Ingredient, and Step."},
        {"role": "user", "content": "Now suggest field names for Recipe."},
    ],
    compaction={"type": "summarize"},
)
print(f"Stop reason: {response.stop_reason}")
```

Three parts make this a beta call. The method is `client.beta.messages.create` on an `AnthropicBedrock` client. The `betas` list names the feature, and the SDK places that value in the request body, where InvokeModel finds it. Finally, `compaction={"type": "summarize"}` is the parameter that belongs to this particular beta.

**Adapting it.** Another beta follows the same pattern. Swap `compact-2026-09-04` for that beta's name, and replace the `compaction` argument with the parameter that the other beta defines.